A deal team's shared folder holds several workbooks with vague names, and the coordinator cannot tell which company or date each one covers. She asks how the finished files are supposed to be named. For workbooks built with the datapack-builder skill, from the investment-banking plugin in Anthropic's financial-services GitHub repository, the final delivery checklist sets this filename convention:

```
CompanyName_DataPack_YYYY-MM-DD.xlsx
```

The name starts with the company, continues with DataPack and ends with the date written as year, month and day, so both facts she wants are visible without opening the file. The checklist closes with two final output items. The file must be saved to outputs under the proper naming convention, and all quality control checks must have passed. A correctly named workbook that has failed a check does not yet meet the checklist.